**Questions and answers: the sponsor's role in Anthropic's clinical-trial-protocol skill**

These answers reflect the publication, data sharing and conflict of interest guidance in Anthropic's clinical-trial-protocol skill (anthropics/healthcare), whose protocols are preliminary and not FDA or IRB approved.

**Can sponsor staff be authors?** Sponsor representatives may be co-authors, alongside eligible investigators and key contributors, if they meet the International Committee of Medical Journal Editors (ICMJE) criteria. Those four criteria are substantial contribution to conception/design or data acquisition/analysis/interpretation, drafting or critical revision for intellectual content, final approval of the published version, and accountability for all aspects. The steering committee or principal investigator settles authorship disputes.

**Why does the sponsor review a manuscript?** It checks accuracy and protects confidential information. The review period is a number of days to be specified, with 30-60 days given as an example, and the sponsor may ask for delays for patent filing or confidentiality.

**How do outside researchers get data?** Qualified researchers submit a reasonable request to the sponsor, stating a research question, and a data use agreement is required. Deidentified individual participant data (IPD) may then be available for meta-analyses or secondary analyses after the primary manuscript is published, typically 6-12 months after publication.

**What happens when a disclosure shows a potential conflict?** Having reviewed the disclosures, the sponsor assesses whether data integrity could be affected. It can increase monitoring, arrange independent data verification, exclude the investigator, or disclose the conflict to the institutional review board (IRB) and in publications. The IRB may review and approve or require further mitigation.